Stagehands at a touring theater company ask a Claude API assistant about load-in times, but the venue schedules live in another company's hosted system. The developer, Anneke, currently exports a spreadsheet every Monday and pastes it into the prompt, and it is stale by Wednesday.

If the scheduling company has deployed a remote MCP server, Anneke can connect to it through the Anthropic MCP connector API. A remote MCP server provides remote access to services and tools through the MCP protocol, which suits data and actions hosted by someone else. She would review that server's documentation, obtain the necessary authentication credentials, and follow the company's own connection instructions.

The server is a third-party service. Anneke should connect only if she trusts it, and only after reviewing its security practices and terms.